**The workflow run finished yesterday and its threads are archived. Too late to find out how many tokens it used?**

You can still work it out. In Claude Managed Agents (dynamic workflows, beta), a session's thread list includes archived threads, whose status is `terminated`.

1. List the session's threads.
2. Pass each response's `next_page` as `page` until `next_page` is `null` or missing.
3. Keep the threads that carry the run's `workflow_run_id`.
4. Skip any thread with no `usage`, and add up the token counts in `usage` for the rest.

These are the API's field names, and some SDKs spell them differently (Java uses `nextPage` and `workflowRunId`). Summing the threads' `list_cost` gives a total that leaves out session runtime, and each of those figures is rounded separately.